One possible reason a Claude Code subagent definition doesn't take effect is a duplicate: another file under the same `.claude/agents/` directory, perhaps in a different subfolder, declares an identical `name`, and just one of the two gets loaded. Giving each file a distinct name prevents the problem. To find files in one directory that clash, and get a proposal to rename or remove all but one of them, run the `/doctor` setup checkup.